**Q: This is a little awkward, but I've been asking an AI about money worries, and last week I pasted in an email I was nervous to send. Is there anything that explains what it actually knows once I share that stuff?**

Claude Academy's "What does AI know about me?" addresses this situation. It begins from the observation that people sometimes ask AI things they wouldn't broadcast, such as medical questions, money worries, and emails they're nervous to send. The question it takes up is what an AI actually knows when you give it details like those. It belongs to "Learning the basics," the first part of the "How AI works" collection, alongside "What happens when you talk to AI?" and "Can you trust what AI tells you?".